**Q: Any community plugin collections for Claude Code that Anthropic has pointed to?**

Anthropic highlighted two in its October 9, 2025 announcement of Claude Code plugins, as examples of community members leading the way on marketplaces (curated collections where developers discover and install plugins). Engineer Dan Ávila's plugin marketplace offered plugins for DevOps automation, documentation generation, project management, and testing suites. Engineer Seth Hobson had curated over 80 specialized sub-agents in his GitHub repository, giving developers access to them via plugins. Sub-agents are purpose-built agents for specialized development tasks.